**Q: Which tools should I hook up so Claude Cowork can prep my sales calls, and how much control do I keep?**

Add a connector, a link that lets Claude work directly with one of your systems, for each tool you want Claude to use. For call prep, connect Salesforce and Google Drive. Apollo is optional: it surfaces recent intent signals and contact changes so the prep sheet reflects what's current. Claude can do more when it works directly with your systems, and you control the permissions and access for those connections. If you skip Apollo, call prep still works from Salesforce, Google Drive and your own files.